Two problems turned up in the scored tests for a subtitle-translation service on the Claude API. The model that grades translations gives different verdicts on the same output, and nearly all sample clips come from comedies. The developer has room for both in his write-up and wonders about the order.

An eval audit, which checks whether a test set and its scoring can be trusted, sorts defects into two severity levels. The first holds defects likely to make the numbers actively misleading. The second holds defects that add noise or limit generality without flipping conclusions.

A non-deterministic judge belongs to the first level, so it leads the report. The comedy-heavy clips limit how far the result extends to other genres. As long as they don't change which prompt wins, they fall in the second level and come afterward.